Each tournament weekend, a chess club's developer pastes the same corrections into the prompt of her pairing agent, because every run begins without the lessons of the last one. She assumes fixing this requires a database.

A place to write notes is enough, and it can be as simple as a Markdown file. Claude Fable 5 performs particularly well when it can record lessons from previous runs and reference them later. This instruction sets the format of such a memory system:

```text
Store one lesson per file with a one-line summary at the top. Record corrections and confirmed approaches alike, including why they mattered.
```

So a note about a pairing mistake and a note about a method that worked both belong in memory, each with its reason. The full recommended prompt also covers upkeep: skip what the repo or chat history already records, update rather than duplicate, and delete wrong notes.